**Q: Just curious, is the Claude for commerce plugin nothing more than a handful of slash commands? I'd love for Claude Code to know the blueprint's design while I'm chatting with it about my agent.**

There is more to it than the four commands. The Claude Code plugin that ships with Claude for commerce, the open-source blueprint for shopping and merchant agents, also carries six skills. Their topics are:

1. the architecture
2. prompt caching
3. UI as tools
4. trust and safety
5. evals
6. merchant operations

Each skill loads whenever a Claude Code conversation matches it, so a discussion of prompt caching for your agent brings in the skill on that topic. These six belong to the plugin and are separate from the five skills that each commerce agent has.